A wedding planning company's coordinator copies a project ID from the browser's address bar of a classic Claude project and enters it in an internal form that labels projects by venue. The call returns `400`, and the body has no code naming a cause.

For project tags, a beta Admin API feature, a `400` error with no error code has a short list of causes. One is an ID without a prefix that the endpoint expects, and the ID in a classic project's URL is such a case. The form needs the ID with its expected prefix. If the ID is correct, the developer checks whether the body or a query parameter is malformed. The remaining cause is a broken limit, either on tag keys in one request or on tags on one project.